`onMeetingStatisticsWarningNotification`, `onMeetingParameterNotification` and `onUserNetworkStatusChanged` belong to the Zoom Meeting SDK's IMeetingServiceEvent interface. As the Zoom plugin's Windows guide describes them, the first reports statistics warnings such as network issues, the second delivers meeting parameters right before the meeting starts, and the third reports changes in a user's network quality.

```cpp
void onMeetingStatisticsWarningNotification(StatisticsWarningType type) override;
void onMeetingParameterNotification(const MeetingParameter* meeting_param) override;
void onUserNetworkStatusChanged(MeetingComponentType type, ConnectionQuality level, unsigned int userId, bool uplink) override;
```